Before the status of an international expansion project can be updated, Claude needs the plugin's configuration and the country's tracker. Both sit in the folder `~/.claude/plugins/config/claude-for-legal/employment-legal/`: the configuration is `CLAUDE.md`, and the tracker is a YAML file named `expansion-[slug].yaml`, where `[slug]` is a placeholder. Loading the configuration comes first and identifying the tracker comes second. This order is set by the instructions of `expansion-update`, a skill in the employment-legal plugin of Anthropic's claude-for-legal GitHub repository.